An air-gapped cluster can still meet the key requirement for federating with the Claude API: its operator pastes a JWKS document, the set of public keys that verify JWT signatures. In other environments, the OIDC-capable identity provider offers a JWKS endpoint that is reachable. Either way, the workload needs a means of getting an identity token from the provider, and whoever configures the connection must hold the Anthropic organization's admin role. Together these are the requirements for setting up Workload Identity Federation.